Solo developers, open-source maintainers and small organizations face the same risks from AI-accelerated attacks as groups with a dedicated security function, according to Anthropic, yet what they need to do is simpler. They should switch on automatic updates, choose managed services rather than hosting things themselves, adopt passkeys or hardware security keys, and activate their code host's free security tools. These four steps appear under the heading "If you don't have a security team" in Anthropic's "Preparing your security program for AI-accelerated offense."